**Bash tool sessions belong to the application**

The bash tool (`bash_20250124`) has no server-side session on the Claude API. Because the API is stateless, no detail of the shell travels from one request to the next, and all shell state exists only in the developer's application. Three decisions therefore fall to that application: the moment the bash session starts, the length of time it stays alive, and the point at which it gets restarted.